**Color tokens in MCP Apps**

Color tokens are the style variables (CSS custom properties from the host client) that supply colors to an MCP App, an interactive interface inside a Claude conversation. They cover backgrounds, text, and borders, and there is also a group of ring tokens. Semantic accent colors, such as `color-text-danger` and `color-background-success`, signal status. Every color token automatically adapts to light and dark mode.

```css
.my-app {
  background: var(--color-background-primary);
  color: var(--color-text-primary);
}
```